Delta on the test set, compared with the starting point, is what counts as the result when a Claude-powered app is hill-climbed with `/claude-api hillclimb`. Hill-climbing means improving the app over repeated rounds against a fixed eval. Along the way, scores rise on the cases that were read while deciding what to change, but those gains belong to the process and are not the outcome. The workflow also warns that tuning on the same cases used for scoring is a way to fool yourself.